**Which installs drop the uninstall line?**

One line of the Helm stop sequence for a compromised Claude Enterprise MCP tunnel isn't run on every install:

```bash
helm uninstall mcp-tunnel -n mcp-tunnel
```

Installs that omit it still run the `kubectl` lines of the sequence, and they borrow the Helm instructions for any step that has nothing written for their own tool. They are the ones managed with `kubectl apply`, which includes Kustomize, or with Argo CD. An Argo CD install has a prerequisite as well: automated sync must be off before the stop commands run.